**What the MCP Inspector saves a developer**

The MCP Inspector eliminates the need to wire a Model Context Protocol (MCP) server up to Claude or another application just to test basic functionality. Development becomes much faster and more focused as a result. The tool, which is browser-based and included in the Python MCP SDK, becomes essential as a developer builds more complex MCP servers.